**For EFS on Agent Platform, does it matter who a Business Associate Agreement is signed with?**

Yes. The two cases have different consequences for Enterprise Frontier Safeguards (EFS), the beta feature on Google Cloud's Agent Platform.

A Business Associate Agreement (BAA) with the cloud provider doesn't lift the restriction on protected health information (PHI). Traffic that includes PHI must not go through EFS, with or without that agreement.

A BAA with Anthropic affects availability for the whole organization. If a company has one, EFS is not currently available to that organization on this platform.

Neither kind of agreement, then, provides a way to use EFS for PHI on Agent Platform.